Suppose inspected users in a Claude Enterprise organization are suddenly blocked, and the AI security server that gives Inference hooks their allow or deny verdicts has stopped receiving those requests. This pattern fits repeated webhook failures on the server's side combined with **Block the request** as the **Failure handling** setting. Once such failures are sustained, enforcement halts, contact with the server ends, and the **Failure handling** choice decides the fate of each inspected request. The mechanism responsible is the Inference hooks circuit breaker, and the blocking lasts until it resets.